Two answers from an AI model can sound equally confident while differing in depth and accuracy. To check for this in your own field, put one question to the model on a mainstream subject and another on a niche subject, set the replies side by side, and see whether its expressed uncertainty shifts between them. This comparison is the coverage probe, part of the Outsider Test exercise in the AI Capabilities and Limitations course at Claude Academy.